**Limits of `cma-server check-gateway`**

`cma-server check-gateway` tests how an MCP gateway handles agent tokens, the short-lived JWTs that a self-hosted Claude Managed Agents server signs to name an agent. Its requests never include a vault credential, the stored credential that can travel alongside the token. A receiver that demands this credential before it lists tools will therefore fail on every run and has to be tested in a session. One property stays unverified by both the command and a session: whether the receiver rejects a vault credential that arrives with no token. Ask the receiver's owner to confirm it.